The Meeting SDK iOS 5-Minute Preflight Runbook in the partner-built Zoom plugin for Claude runs through eight numbered parts in a fixed order:

1. Integration surface
2. Required credentials
3. Lifecycle order
4. Event/state handling
5. Cleanup and upgrade posture
6. Quick probes
7. Fast decision tree
8. Source checkpoints

The first five parts are confirmations. The last three give tests to try, a mapping from symptoms to likely causes, and links to the official and raw docs.